# Four misreadings of Claude Tag settings, corrected

Claude Tag settings govern Claude in Slack and can be edited through the Claude Tag API, which is in beta for Claude Enterprise organizations only. These four assumptions about them are wrong.

**"Every channel needs its own full set of values."** A channel inherits by default, both from its workspace and from the organization's Slack defaults, which an organization owner sets in claude.ai. If the channel should follow those values, leave the setting alone.

**"The update response shows everything that is in effect."** Updating a channel returns only what the channel itself stores. A setting that is missing from the response can still apply through the workspace or the organization's defaults.

**"A channel's value always replaces the workspace's value."** For most settings, the workspace's value reaches only the channels that don't set their own. Instructions work differently. Suppose a workspace tells Claude to keep replies short and a channel tells it to link to the team's runbook. The channel's instructions are added to the workspace's, so both sets apply there.

**"Anything that is stored can be cleared with `null`."** Sending `null` normally returns a setting to its inherited value, but two stored values refuse it with a `400`. One is the reply mode, the setting for how Claude takes part in a channel. The other is an environment that's a restricted runner pool, meaning a pool that only some members may use and that an organization owner chooses in claude.ai.